If an organization has no saved value for Claude Approvals, a policy file in one of its repositories can turn the feature on, or Anthropic staff can turn it off. The Claude Compliance API attributes those changes to a `system_actor` and an `anthropic_actor` respectively. A human actor indicates that someone chose on or off in the organization's settings. All of these organization-wide changes appear in `GET /v1/compliance/activities` as `claude_code_approvals_org_settings_updated`.